# Decision guide: what to do after Anthropic's directory scans your plugin

Start in the developer portal at claude.ai/directory/manage. Open the plugin from **Submissions** and go to the **Versions** tab, where each commit that the directory has scanned appears with the result of its checks. If the newest version isn't live, the plugin's page explains why. Then match what you see to a row.

| What the portal shows | What it means | Next move |
|---|---|---|
| Passes every check | The version can be published | Publish it, since passing alone doesn't make it live |
| Held for a reviewer | An Anthropic reviewer reads the version | It goes live only after the reviewer clears it |
| Doesn't pass | The portal lists the rules that the version breaks | Fix those rules in the repository |
| No result | The commit couldn't be fetched, or the scan ended without a result | Read the plugin's page |

The first three rows are the states that a finished scan can produce.

**If the failure came from the security scan,** look for the category of the finding, for example **Sends data to an undisclosed destination**. The portal displays a category only when the scan recorded one.

**If there is no result,** the plugin's page tells you which of two situations applies: the directory will retry on its own, or something in the repository needs fixing. After you make any fix, select **Check for new commits** on the plugin's page to run the scan again.